**Orange's adoption of Claude for manga translation, in stages**

Anthropic's case study of Orange, a startup that publishes English translations of digital manga, describes its adoption of Claude. The main stages were these.

**Evaluation.** Orange tested various AI models together with professional translators. Rei Kuroda, Orange's VP of Studio Localization/Head of International Business, reported the outcome: "Our existing model couldn't solve several issues, but Claude 3 Opus solved every issue that we had. Our translators were very surprised and strongly recommended Opus for translation."

**Selection.** Support also set Anthropic apart. Kuroda called its sales, support and marketing teams "fantastic" and added, "AI companies don't usually offer so much support for startups, but the Anthropic team is unique in that regard."

**Migration.** Orange then moved to Claude 3.5 Sonnet. In Kuroda's words, "It's now faster and cheaper, provides more concise expressions, closer to the style of manga." Claude 3.5 Sonnet could also process images directly, so intermediate processing steps dropped out of the workflow.

**The system as described in the case study.** Orange's implementation combines several AI technologies around Claude. A Claude-powered translation agent model does the core translation, inpainting technology handles visual elements, Claude 3.5 Sonnet takes images as direct input, and quality assurance automation streamlines the review process. Beyond localization itself, Orange writes code and creates internal tools with Claude.

**Reported outcome.** The case study credits the Claude-based approach with efficiency improvements of 5-7x over the processes that Orange used before.